The `commands/` directory is a legacy format for Claude Code plugins, according to the plugin-dev toolkit's `/plugin-dev:create-plugin` command. For new plugins, the command says that user-invoked slash commands should be created as skills, each in a file at this path:

```
skills/<name>/SKILL.md
```

It adds that the two formats are loaded identically and that file layout is the only difference between them. The older `commands/` directory is not ruled out, since it remains an acceptable legacy alternative.